Hannah is the only technical person at a small translation bureau. She has a terminal open and her key stored in `ANTHROPIC_API_KEY`, and she wants to start recording her Claude organization's activity without writing a program.

A single curl command to the Claude API enables the Compliance API, which begins capturing organization activity events:

```bash
curl https://api.anthropic.com/v1/organizations/compliance_settings \
    -H 'Content-Type: application/json' \
    -H 'anthropic-version: 2026-10-21' \
    -H "Authorization: Bearer $ANTHROPIC_API_KEY" \
    -d '{"state": {"type": "enabled"}}'
```

The call goes to the Update Compliance Settings endpoint, `POST /v1/organizations/compliance_settings`. The key travels as a bearer token in the `Authorization` header, and the JSON body sets `state` to the object `{"type": "enabled"}`. The `anthropic-version` header, shown here with the value `2026-10-21`, is optional for this endpoint. A 200 response containing `"state": {"type": "enabled"}` tells Hannah that the Compliance API is on.